`multiagent` is the agent field that sets up coordination of multiple agents or subagents in Claude Managed Agents (beta). Its shape is as follows, with the contents of `subagents` elided:

```
multiagent: {type: "multiagent_20261001", subagents: {...}, workflows: {type: "enabled"}}
```

The field is set on the agent, and it is paired with a line in the system prompt that says when to start a workflow run. Working with a multiagent setup also involves session threads and cross-posted tool confirmations.